Bug tickets are piling up for an email-drafting tool because its monitoring opens one for any reason given for a missed cache. Several tickets describe cases where nobody could find a changed prompt.

Cache diagnostics on the Claude API returns `cache_miss_reason` as a discriminated union, an object whose `type` determines its meaning, and the six types fall into two groups. `model_changed`, `system_changed`, `tools_changed` and `messages_changed` identify the first point where the request diverged from the previous one. `previous_message_not_found` and `unavailable` mean that no comparison was produced. The monitoring code, here in Python, can separate the groups and route them differently:

```python
CHANGED = {"model_changed", "system_changed", "tools_changed", "messages_changed"}

diagnostics = response.diagnostics
if diagnostics is not None and diagnostics.cache_miss_reason is not None:
    reason = diagnostics.cache_miss_reason.type
    if reason in CHANGED:
        print(f"Request diverged: {reason}")
    else:
        print(f"No comparison produced: {reason}")
```